A freelance course creator is about to produce her first set of lesson videos. She cares that they look like they come from her business, and she asks at what point that identity gets settled: at the start, or after the videos already exist.

With the Video Creation Skills plugin for Claude, it comes at the start. The plugin builds the user's brand kit first, before it makes videos. A brand kit is the collection of elements that identify a business's look. The plugin's marketplace listing puts the step in these words: "Builds your brand kit first." Since the plugin's output is branded, narrated video, the kit is in place by the time her tutorials are made. She should therefore expect the brand kit as the opening step, ahead of voicing, review and export.